# Code review: summarizing settings changes from the Claude Compliance API

The Python function under review takes a parsed `ClaudeOrganizationSettingsUpdated` activity from `GET /v1/compliance/activities` and prints its changes.

```python
def summarize(activity):
    for update in activity["updates"]:
        kind = update.get("type", "")
        if "voice" in kind:
            print("Voice mode:", update.get("current_value"))
        elif kind.startswith("claude_meetings_"):
            print(kind, "on" if update.get("current_value") else "off")
```

**1. The `"voice"` test merges two settings.** `voice_mode_enabled` concerns voice mode, which is spoken conversation with Claude. `claude_meetings_voice_requests_enabled` concerns whether members can ask Claude out loud, in meetings, for what needs their connectors. Compare exact type strings.

**2. Some meeting settings are not switches.** On and off suit `claude_meetings_member_connectors_enabled` (Claude using a member's connectors when that member asks during a meeting) and `claude_meetings_auto_join_default_enabled` (whether Auto-join is preselected and offered to members who have not chosen). They fail for `claude_meetings_reply_limit_members`, the limit on how replies from members' connectors post in meetings with only members and trusted guests. Its values are `"members_choose"`, `"never_post"`, `"require_review"`, `"unspecified"` or null, so `"never_post"` would print as "on". When its `previous_value` is null, the organization had not set it and members chose.

**3. Null prints as "off".** The switch-style values are boolean or null, and the truthiness test hides the difference.

**4. Other settings vanish.** `code_execution_enabled`, the boolean-or-null setting that lets Claude run code and create files, matches neither branch.

Suggested replacement:

```python
def summarize(activity):
    for update in activity["updates"]:
        print(update.get("type"),
              repr(update.get("previous_value")), "->",
              repr(update.get("current_value")))
```